**Q: `ParentPlatform` mixes blockchains with exchanges. How does tres-wallets-upload tell which entries are on-chain?**

It works by exclusion. The tres-wallets-upload skill in the TRES Finance plugin for Claude Code carries a local list of exchanges, custodians and banks, including `BINANCE_EXCHANGE`, `COINBASE`, `KRAKEN`, `FIREBLOCKS`, `BITGO`, `ANCHORAGE` and `CHASE`, and removes those values from `ParentPlatform`, the TRES enum of platforms. Any platform not on that list is treated as an on-chain wallet that needs a standard blockchain address. The skill describes this list as a local heuristic for the on-chain filter. Its authoritative, live list of supported exchanges is fetched separately, in Step EX-1 of the Exchange Flow.